**Most of my week is loading files, fixing broken pipelines and working out why a Spark job misbehaved. Does the Oracle AI Data Platform plugin for Claude Code touch any of that?**

All three are in its listed scope. Oracle's plugin, the Oracle AI Data Platform Workbench Engineer Agent, ingests files, and it both authors pipelines and repairs them. For troubleshooting, it debugs via the Spark UI. Its listing in the Claude plugin marketplace adds two other areas of data engineering work on Oracle AI Data Platform (AIDP): the plugin profiles data and sets quality rules, and it provisions clusters. It is a 37-skill agent that operates the Spark/Delta lakehouse in natural language.